**Q: Someone told me an Anthropic rep closed 2.5 times as many deals after the company launched its Buying Agent. Is that right?**

Yes, that matches what Carl Johnson, a sales development leader at Anthropic, wrote on September 30, 2026. He reported that Ojas, an inside sales rep at Anthropic, increased his output of closed won deals (deals that ended in a sale) 2.5x after the Buying Agent launched. That agent, built on Claude Managed Agents (beta), chats with prospective buyers and escalates some of them to human reps. Johnson's explanation for the gain was that the agent let Ojas focus on "highly educated and ready customers who just needed help getting across the line." The 2.5x figure describes Ojas's results specifically.